Two models are involved in producing the reasoning text that a developer reads in a Claude API response. Claude first does its full thinking on the request. Then a separate model summarizes that thinking and preserves its main ideas. The result of this second step is what fills the thinking block, so someone debugging a math answer by reading the block is looking at a summary and not at Claude's raw thinking.